Real-time tracking of Zoom SDK usage minutes can rely either on calling an API at intervals, known as periodic polling, or on receiving events such as `meeting.participant_joined` and `meeting.participant_left` through webhooks. Webhooks are said to be the more accurate of the two. That claim, and the advice "Use webhooks for real-time", come from the minutes-calculation guide of the Zoom plugin, a partner-built Claude plugin kept in anthropics/knowledge-work-plugins.